A settings screen in a tabletop-game design tool lets users pick which Claude model turns their monster descriptions into stat blocks with fixed fields. The developer is adding Fable and Mythos choices to the dropdown and wants to list only those that can be held to that fixed shape.

Holding a reply to a shape is the job of structured outputs on Claude Platform: the request includes a JSON schema, and Claude's response follows it. The feature is stable, and seven models from these two families support it.

Fable:
- `claude-fable-5-2`
- `claude-fable-5-1`
- `claude-fable-5`

Mythos:
- `claude-mythos-5-2`
- `claude-mythos-5-1`
- `claude-mythos-5`
- `claude-mythos-preview`

In the Anthropic Python SDK, the chosen ID goes into the `model` argument of `client.messages.parse()`, the Pydantic stat-block class goes into `output_format`, and the parsed result is read from `response.parsed_output`.